Automated reports, alerts and other workflows for marketing data are what one Claude marketplace listing says users can build with its plugin. That plugin is Profound, which gives access from Claude to Profound's visibility, citation and AI bot traffic data. The claim about these workflows comes from the plugin's own marketplace page, which presents them as a way to power a user's marketing data.